A chief financial officer is asked to fund AI tooling for the engineering team and wants a hard number on turnaround time from a real company, with a clear note of who measured it.

Anthropic's case study of etoro, the trading and investing platform, offers figures that etoro itself reports. With AI placed at the center of how fixes reach traders, etoro says bug fixing is 19 times faster: a fix takes 2.5 hours, against 48 hours before. etoro also says the most requested fixes reach users' phones in one to five days. The case study names two systems in this process: AutoFix, which resolves bugs in the new mobile app unattended, and AutoBuilder, which turns a Jira ticket into a shipped feature. The CFO should record these as etoro's own numbers.